**I'm new to this and expected a plugin to need a whole project scaffold. How many files does the hello-world sample for Claude Code actually have?**

Two. The hello-world sample in `minimal-plugin.md`, part of the plugin-structure skill in Anthropic's plugin-dev plugin, contains a manifest and a single command file, laid out like this:

```
hello-world/
├── .claude-plugin/
│   └── plugin.json
└── commands/
    └── hello.md
```

The manifest, the JSON file that identifies the plugin, sits at `.claude-plugin/plugin.json`. The one command lives at `commands/hello.md`. Nothing else appears in the tree: there is no `agents/` folder, no `hooks/` folder and no scripts in this sample.